**What a Claude Code plugin marketplace must declare**

To define a plugin marketplace for Claude Code, a maintainer has to state what the marketplace is called, who maintains it, and which plugins it offers. In `marketplace.json`, those answers go in the string `name`, the object `owner`, and the array `plugins`, and all three are required. The maintainer object needs only a `name`; an `email` and a `url` can be added or left out. A mistake in one plugin's entry doesn't take down the rest of the catalog, because the items in `plugins` are validated one at a time.

A minimal maintainer object looks like this:

```json
"owner": { "name": "Platform Team" }
```